A developer who wants to work on a Model Context Protocol (MCP) SDK, improve the project's tooling, or contribute to the specification itself can do so directly. All three kinds of work are open to direct contribution, and a single document addresses them, so a person interested in SDK work and a person interested in the specification turn to the same place. That document is the MCP contributing guide.